A hospital pharmacist reviewing a draft protocol wonders how a trial can promise secrecy while outsiders still look through his dispensing files. The example confidentiality text in the FDA protocol template of the clinical-trial-protocol skill, from Anthropic's anthropics/healthcare repository, covers both points, though the template says customization will be required.

Confidentiality in that text covers testing of biological samples and genetic tests in addition to clinical information. No information about the study or its data is released to any unauthorized third party without the sponsor's prior written approval.

Certain parties may still inspect all documents and records the investigator is required to maintain: the study monitor, other authorized representatives of the sponsor, and representatives of the Institutional Review Board (IRB), regulatory agencies or the pharmaceutical company supplying study product. These records include medical records (office, clinic or hospital) and pharmacy records, and the clinical site will permit access.